**Which unlink call matches the credentials you hold?**

A back end that uses Linked billing, part of Claude Platform OAuth, can disconnect a customer in two ways. Claude Platform OAuth is a Beta Service, so endpoints and behavior can change, and it might not be suitable for production use. A *connection* (`ocon_…`) ties the customer's Claude organization to their user profile (`uprof_…`) in your organization. Two questions pick the route.

**1. Must exactly one connection end?** Then send a revocation request to `auth.claude.com` with its `connection_id`. The Claude API's unlink endpoint on `api.anthropic.com` can't target a single connection. It always ends every connection of your app on the profile.

**2. If all of them should end, which credential does the calling service have?**

- With your app's client authentication, send the revocation request with `user_profile_id`. It needs no beta header.
- With an access token for your app's operator service account, call `POST /v1/user_profiles/{id}/unlink` and include the beta header `user-profiles-search-2026-08-30`.

These two calls end the same set of connections. For the unlink endpoint, `oauth_app_id` names the app by its client ID. In this cURL call, `ANTHROPIC_AUTH_TOKEN` holds the operator service account's access token:

```bash
curl https://api.anthropic.com/v1/user_profiles/uprof_01HV9Z/unlink \
  -H "authorization: Bearer $ANTHROPIC_AUTH_TOKEN" \
  -H "anthropic-version: 2026-10-21" \
  -H "anthropic-beta: user-profiles-search-2026-08-30" \
  -H "content-type: application/json" \
  -d '{"oauth_app_id": "clid_01ABcDeFgHiJkLmNoPqRsTuV"}'
```

Read `revoked_connection_ids` in the response. An empty list means that no connection was active.